When a shell command produces a huge amount of text and an application forwards all of it to Claude, the request can become oversized. The Claude API rejects such a request, since it never trims tool results to make them fit. The remedy sits in the application: cut long output down, for example to the first 100 lines with a note giving the total line count, before sending the `tool_result`. Any implementation of the bash tool has to handle this output limit itself.